**Decision Guide: Placing an Adverse Event on the Five-Category Relatedness Scale**

This guide follows the example text in section 8.3.3.2 of the NIH/FDA protocol template in the clinical-trial-protocol skill, part of Anthropic's anthropics/healthcare repository. The categories are customizable examples. "Dechallenge" means withdrawal of the study intervention, and "rechallenge" means giving it again. Clinical events here include abnormal laboratory test results.

**First, review other causes.** The template requires considering etiologies such as the natural history of the underlying disease, concurrent illness, concomitant therapy, study-related procedures, accidents and other external factors. In a clinical trial, the study intervention must always be suspect.

**Can other contributing factors be ruled out, with clear evidence of causation?** Choose *Definitely Related*. The event has a plausible time relationship to administration, cannot be explained by concurrent disease or other drugs or chemicals, and should respond plausibly to dechallenge. It must be pharmacologically or phenomenologically definitive, using a satisfactory rechallenge procedure if necessary.

**Does evidence suggest causation, with other factors unlikely?** Choose *Probably Related*. Onset falls within a reasonable time after administration, concurrent disease or other drugs or chemicals are unlikely explanations, and dechallenge brings a clinically reasonable response. No rechallenge information is required.

**Is there some evidence, though other factors may have contributed?** Choose *Potentially Related*. The participant's clinical condition or concomitant events are examples of such factors. An early rating of "possibly related" can be flagged for more information and upgraded later to "probably related" or "definitely related", as appropriate.

**Does timing make causation improbable, while other drugs, chemicals or underlying disease plausibly explain the event?** Choose *Unlikely to be related*.

**Is the event completely independent of administration, and/or definitely tied by evidence to another cause?** Choose *Not Related*. The clinician must document an alternative, definitive etiology.